An engineering manager at a publicly listed company sees small startups adopt an AI coding tool in a week and wonders why her own rollout is stalled. Justin Spratt, Executive, AI Partnerships at Quantium, an Australian AI and data analytics firm, gave his explanation in a Q&A with Anthropic. Rolling out Claude Code at enterprise scale, he said, gets hard for the same reason Claude Cowork does: governance. In his words, "You can't deploy Claude Code inside a listed enterprise and let an engineer use it against production data without identity mapping and access controls in place." Smaller organizations have fewer constraints, which Spratt said is why pilots often happen there first. Quantium's own focus was enterprise scale, where he said the change management challenge is greatest.